**Q: I think a colleague typed the wrong issuer when connecting our first authorization server to Claude Tag. Now my new server clashes with its audience. What's the fix?**

It depends on which server really owns the identifier. Claude Tag's **Federated agent access** doesn't let two authorization servers share an audience, since a token minted for one would work at the other.

Start with the new server. In the **Connect an authorization server** dialog, put the issuer identifier that server publishes in the **Issuer URL** field.

If that identifier is the one the first server holds by mistake, as you suspect, correct the first server. Remove it and connect it again, entering its own issuer URL rather than its old audience. Changing connections needs an organization Owner, or an admin with full Claude Tag management permission.